**Will Anthropic Python SDK 1.x install on the same Python interpreter as 0.x?**

*Our container image uses an older Python, and I figured an SDK upgrade wouldn't care about the interpreter.*

That assumption isn't safe. Version 1.x of the Anthropic Python SDK sets a new minimum Python version, so an interpreter that was fine for a 0.x release may fall below the requirement. The minimum is stated in the SDK's upgrade guide:

```
https://github.com/anthropics/anthropic-sdk-python/blob/main/MIGRATION.md
```

Look up the version there and compare it with the Python in your image before you upgrade the package. That guide also covers the 0.x to 1.x breaking changes and the upgrade command.